**`file_upload` needs a directory that downloads never reach**

`file_upload`, an off-by-default member of the Claude API's browser use tool, should draw from a dedicated upload directory that is not the browser's download directory. Reusing the download location means any file a page causes the browser to fetch becomes eligible for upload. Skipping path limits altogether is broader still: a malicious page could direct any file the executor can read to a site under its control.